For knowledge work that is not technical, Anthropic offers agentic capabilities, meaning that Claude completes a task autonomously after a person hands it over. The user grants Claude access to local files, and Claude then works through the assignment on its own. The product that does this is called Claude Cowork, or simply Cowork, and Anthropic summarizes it this way: "Give Claude access to your local files and let it complete tasks autonomously."